**Q: I'm an accountant. Is there something in Claude built for my side of the work, or is the QuickBooks plugin all there is from Intuit?**

There is a second plugin for accountants, called Intuit Accountant Suite. It is separate from the Intuit QuickBooks plugin, so it is added on its own, from Plugins in Claude. As of the Claude changelog entry of December 7, 2026, Intuit Accountant Suite is in beta in the US. The same entry lists the Intuit QuickBooks plugin as available in the US on every Claude plan, on web and desktop.